Two TypeScript services at a garden-supply retailer define the same stock-lookup tool for Claude, and both need its arguments to arrive progressively. One service is pinned to an older SDK release, so the team asks whether the same definition can be copied across.

The Claude API flag is `eager_input_streaming: true`, which streams tool input as it is generated. Where it goes depends on the `@anthropic-ai/sdk` version. From 0.136.0 on, it is an option passed into the beta helper `betaZodTool({...})`. Earlier releases need it spread onto the tool object that the helper returns.

```typescript
import { betaZodTool } from "@anthropic-ai/sdk/helpers/beta/zod";
import { z } from "zod";

// 0.136.0 and later
const checkStock = betaZodTool({
  name: "check_stock",
  description: "Check stock for a product",
  inputSchema: z.object({ product: z.string() }),
  run: async ({ product }) => `${product} is in stock`,
  eager_input_streaming: true,
});

// before 0.136.0
const checkStockOld = {
  ...betaZodTool({
    name: "check_stock",
    description: "Check stock for a product",
    inputSchema: z.object({ product: z.string() }),
    run: async ({ product }) => `${product} is in stock`,
  }),
  eager_input_streaming: true,
};
```